**The ending `Claude needs to work from that newer version first`**

Claude Code's messages about a stopped repeat publish of an artifact close with an instruction for Claude, and this is one of them:

```text
Not published: Claude sent the same content again after a newer version of the artifact turned it away. Claude needs to work from that newer version first.
```

The variant that starts `Not published: Claude sent its changes again` can end the same way. If Claude stopped at that point, ask it to fetch the artifact's current version, merge its changes in, and publish again.